**Q: Swapping material on a quote touches more than the material price, doesn't it? And how does that compare with a quantity change?**

A: It does touch more. According to the `quote-build` skill in Anthropic's Claude for Manufacturing plugin, a material change means a new price at a new date, a new scrap allowance, and possibly a new routing. The routing is not certain to change, but it may. A quantity change has a different effect: setup re-amortizes, meaning it is spread again across the new quantity. These knock-on effects are why the skill has Claude re-run the affected lines of the cost buildup when a parameter changes, since adjusting the total by hand loses them.